**Q: I've been reading through the TechStart hiring analysis in the Claude Agent SDK cookbook, and I assumed it never says where its numbers come from. Did I miss something?**

You did, and it is at the very bottom. The footer of `hiring_decision.md`, the sample report in the chief of staff agent example of anthropics/claude-cookbooks, names three files as its data sources:

```
**Data Sources:** hiring_costs.csv, burn_rate.csv, revenue_forecast.json
```

Two are CSV files, `hiring_costs.csv` and `burn_rate.csv`, and the third is a JSON file, `revenue_forecast.json`. The same footer credits the analysis to the "Chief of Staff Financial Analysis Team" and sets the next review for "After July 2024 revenue close". TechStart Inc is a made-up company, so the report's figures are sample data.